Two changes reached VS Code users of Claude Code on April 28, 2026, in release 2.1.120. Dictating by voice in the extension started following the user's configured language, read from the `language` setting in `~/.claude/settings.json`. The plain-text session cost reply was also replaced by the native Account & Usage dialog, which opened when the user typed `/usage`.